**Writing a typed parser for paused responses. Which fields matter, and which ones get echoed back?**

Model three fields for Resumable Messages (beta, header `resumption-2026-10-08`), each with its own role:

- `content` holds the complete blocks. These go back to the Claude API in an `assistant` message at the end of `messages`.
- `stop_details.resumption` holds the token, in the shape `{"type": "available", "token": "..."}`. The token value goes into `resumption.token` on the next request.
- `incomplete_content` shows unfinished output, such as an `incomplete_text` item. It is for information only, so its items never go into `messages`.

Leaving the unfinished part out loses nothing, because the token stands for the incomplete block and the API replays that block when you resume.